No folder called `/data` exists at the root of his machine, so a developer building a seed-catalog assistant for a garden center starts replacing the certificate paths in a config file with ones from his home directory.

That config belongs to the proxy in the MCP tunnels quickstart on Claude Platform. MCP tunnels let Claude call a private MCP server and are in research preview, available by request. The proxy terminates inner TLS with a certificate signed by a CA he controls, and its config names the files as the container sees them:

```yaml
tls:
  cert_file: /data/tls.crt
  key_file: /data/tls.key
```

The files themselves sit in the project's `./data` directory on the host. The `mcp-proxy` service in `docker-compose.yaml` mounts that directory read-only:

```yaml
volumes:
  - ./data:/data:ro
```

He leaves the container paths alone and confirms that `data/tls.crt` and `data/tls.key` exist.